**Briefing: call data, events and security in Zoom Phone integrations**

This briefing summarizes what build-zoom-phone-integration, the Zoom Phone reference skill in the partner-built Zoom plugin of Anthropic's knowledge-work-plugins repository, says about data and its protection.

*Identifiers.* To correlate records, an integration should store three call identifiers:

```
call_id
call_history_uuid
call_element_id
```

*Versions.* Data mapping should be migration-safe across v1 -> v2 -> v3, and it must cope with renamed fields. A related scenario in the skill is a call analytics migration, in which an integration moves from legacy call logs to call history/call elements.

*Event-driven work.* Two scenarios depend on events. A real-time operational board is fed by `phone.*` webhook events. An SMS engagement workflow pairs the URI scheme `zoomphonesms://` with `zp-sms-log-event`.

*Administration.* The skill also describes admin automation of call-handling settings, applied to users, auto-receptionists and call queues.

*Security.* Hardening is the final step of the skill's lifecycle pattern, and it has three named parts: origin validation, webhook signature validation and least-privilege scopes. For an operational board built on `phone.*` webhooks, that means validating the signature on the events it receives, and the scopes of the integration's OAuth app should be kept to the least privilege needed.